**Annotated listing: a Java program that connects to Claude Managed Agents and builds an environment**

This short program uses the Anthropic Java SDK, where Claude Managed Agents sits in the beta namespace, `client.beta()`. The numbered comments are explained underneath.

```java
import com.anthropic.client.okhttp.AnthropicOkHttpClient;
import com.anthropic.models.beta.environments.BetaCloudConfigParams;
import com.anthropic.models.beta.environments.BetaLimitedNetworkParams;
import com.anthropic.models.beta.environments.EnvironmentCreateParams;

var client = AnthropicOkHttpClient.fromEnv();                       // (1)

var environment = client.beta().environments().create(              // (2)
    EnvironmentCreateParams.builder()
        .name("my-dev-env")
        .config(BetaCloudConfigParams.builder()                     // (3)
            .networking(BetaLimitedNetworkParams.builder()          // (4)
                .allowPackageManagers(true)
                .allowMcpServers(true)
                .build())
            .build())
        .build());

System.out.println("Environment ID: " + environment.id());          // (5)
```

**(1)** No key appears on this line or anywhere else in the file. `fromEnv()` is the default way to obtain a client, and it resolves credentials from the surroundings of the process. Three sources qualify: the `ANTHROPIC_API_KEY` variable, the `ANTHROPIC_AUTH_TOKEN` variable, or the profile left behind by `ant auth login`.

**(2)** This is the call that creates the environment. Its argument, `EnvironmentCreateParams`, is the outermost of three nested builders and carries the name and the config.

**(3)** The middle layer is `BetaCloudConfigParams`. It goes into `.config(...)` and in turn exposes `.networking(...)`.

**(4)** Innermost is `BetaLimitedNetworkParams`, which sets up limited networking for the cloud environment. The first switch permits package managers, and the second permits MCP servers. Each layer closes with its own `.build()`, so three of them appear. All three parameter classes come from one package, `com.anthropic.models.beta.environments`, whereas the client class comes from `com.anthropic.client.okhttp`.

**(5)** The returned object exposes `id()`, and the printed value begins with `env_`.